`agent_id`, `parent_agent_id`, `workflow.run_id` and `workflow.name` identify who ran a tool on the `claude_code.tool` span in Claude Code's OpenTelemetry traces (beta). `agent_id` is the subagent or teammate that ran it and is absent on the main session. `parent_agent_id` is the agent that spawned that agent, absent for the main session and for agents spawned directly from it. `workflow.run_id`, prefixed `wf_`, is the Workflow tool run that spawned the agent, absent for agents not spawned by a workflow. `workflow.name` names that workflow, with user-authored names replaced by `custom` unless `OTEL_LOG_TOOL_DETAILS` is set.